**Q: A tool we marked `"allow"` got stopped during a task in Claude Desktop's Claude tab. No prompt, it just didn't run. The user was in Auto mode. How is that possible?**

Auto mode adds its own review. In Claude Desktop on 3P, `"allow"` in a managed MCP server's `toolPolicy` removes the approval prompt in tasks, but in Auto mode in the Claude tab a safety classifier still reviews calls to that tool and can block them.

The picture differs in Manual mode. When Claude Desktop has switched a task or scheduled run to Manual, for example because the task's model doesn't support Auto mode, `"allow"` still applies and the classifier doesn't review the call. The same tool can therefore be reviewed in one task and run unreviewed in another.